**New to this: I asked the MCP Registry for 100 servers and got them. How do I get page 2? Is there a page number?**

The `GET /v0.1/servers` endpoint of the MCP Registry (currently in preview) pages with cursors. A cursor is a value from one response that you send back to get the next batch. The first request sets a `limit`:

```bash
curl "https://registry.modelcontextprotocol.io/v0.1/servers?limit=100"
```

The response holds a `servers` array and a `metadata` object with `count` and `nextCursor`:

```jsonc
{
  "servers": [
    /* ... */
  ],
  "metadata": {
    "count": 100,
    "nextCursor": "com.example/my-server:1.0.0",
  },
}
```

Take the `nextCursor` value and pass it as the `cursor` query parameter:

```bash
curl "https://registry.modelcontextprotocol.io/v0.1/servers?limit=100&cursor=com.example/my-server:1.0.0"
```

Note that the two names differ: you read `nextCursor` from the response and send `cursor` in the request.